`incomplete: true` is a value that can appear on a `content_block_stop` event, the event that closes a content block in a Claude Messages API stream. It occurs when the request enables Resumable Messages, which are in beta. A block marked this way isn't part of the final `content`, so code should neither parse its tool input nor wait for its thinking signature.